# Which title or tag applies after several updates? (TypeScript Agent SDK)

The latest value wins. If an application built on `@anthropic-ai/claude-agent-sdk` retitles a session three times, the session keeps the third title, and if it tags the session again as work progresses, the newest tag replaces the effect of earlier ones. Repeating these updates is safe. This last-call-wins behavior belongs to two TypeScript Agent SDK functions: `renameSession()` for titles and `tagSession()` for tags.

```typescript
import { tagSession } from "@anthropic-ai/claude-agent-sdk";

// sessionId is the UUID of an existing session
await tagSession(sessionId, "in-progress");
await tagSession(sessionId, "done"); // the tag is now "done"
```